A useful finding gives the size of a change and where it came from, as in the illustrative example "Win rate fell to 14% from 22%, and the drop is entirely in leads from the trade show list". Reporting only "Win rate is yellow" falls short, because a cutoff assigns a status color without explaining anything. The instruction is to let cutoffs pick what needs attention and then look at why. This guidance ends the thresholds file of growth-pulse, a skill in Anthropic's small-business plugin.